Keeping terminology and brand voice consistent in every language is the stated purpose of one feature in a translation plugin for Claude. Three kinds of organizational settings serve that purpose: glossaries, style rules, and custom instructions. The Claude marketplace listing for the DeepL plugin says that these three are applied automatically when DeepL is used from a Claude chat.